**Can a GovCloud or AWS China role be used with Claude?**

If your IAM role is in AWS GovCloud (US) or AWS China, it cannot be connected for Claude to sign in to. The account has to belong to the standard AWS partition, and you need to be able to create both an IAM role and an IAM identity provider there. These are prerequisites of the AWS role connection in Claude Tag, so check them before you start the setup.